**Reading error codes when listing project tag keys fails**

When a call to the Claude Admin API's List Project Tag Keys endpoint (beta, eligible Claude Enterprise organizations) fails with HTTP 400 or 403, the response body may carry a more specific code at `error.details.error_code`. A 403 can have the code `sandbox_egress_restricted`. A 400 can have the code `cmek_key_disabled`. These two exist in addition to the general HTTP errors, which `GET /v1/organizations/apps/project_tag_keys` can return like any other method.